Only certain patent claims are licensed by a contributor to the Anthropic Terraform project: those the contributor can license and that are necessarily infringed by the contribution, alone or combined with the Work (the Anthropic-owned or Anthropic-managed product) to which it was submitted. For those claims, Anthropic, PBC and recipients of its software may make, have made, use, offer to sell, sell, import, and otherwise transfer the Work on perpetual, worldwide, non-exclusive, no-charge, royalty-free terms. The license is irrevocable apart from what is stated in the clause that grants it, section 3 of the project's Individual Contributor License Agreement (CLA) v2.2.